**`ccr_agent_proxy_provisioning_credential_rejected`**

`ccr_agent_proxy_provisioning_credential_rejected` appears in the Compliance API feed (`GET /v1/compliance/activities`) when an organization owner rejected a credential that a teammate submitted via an agent proxy provisioning link, a one-time link into a Claude Code agent proxy profile. The credential and its disabled rule were deleted, and the link was revoked. The `actor` is the owner, while `submitted_by_user_id` records the submitter for attribution, for example `"user_01HX..."`. The activity also includes `credential_id`, `link_id`, `profile_id` and `rule_id`.